A Ruby developer can ask Claude Code in plain language to "rename the Invoice module across the project" or to "find all references to UserController." Requests such as "what does this class do" and "go to the definition of this method" are made the same way. The Ruby code intelligence behind these requests becomes available to Claude Code automatically after enabling the Claude marketplace plugin named Ruby LSP.